The Claude Go SDK provides refusal fallbacks in two forms, and both have to be configured by the developer. A refusal fallback is another model that handles a request after Claude Fable 5.2 (`claude-fable-5-2`) declines it. The first form is server-side: a `Fallbacks` parameter sent with a beta on `client.Beta.Messages.New`, documented only for the Claude API and Claude Models on Google Cloud (Anthropic managed). The second is a client-side middleware from `lib/betafallback`, meant for every other platform. With neither one in place, a refused request simply stops.